A procurement officer at a credit union wants to know why a bank would feel comfortable partnering with a particular AI company, beyond benchmark scores. In Anthropic's customer story about bunq, the neobank's team gave its view of the fit. They said: "Anthropic's focus on trust, safety, and reasoning aligns perfectly with bunq's mission to make life easy without ever compromising security." The same team also described how early they consider their work to be: "We're just scratching the surface of what AI can do for banking." The officer can cite these as bunq's own statements, one tying its choice to Anthropic's emphasis on trust, safety and reasoning, the other signaling that bunq expects more uses of AI ahead.